**Mixing synchronous and asynchronous Claude calls on one Java client**

An application may use plain synchronous calls in most places and still want a few requests to run asynchronously. The client that `AnthropicOkHttpClient.fromEnv()` creates in the Anthropic Java SDK is synchronous, so `messages().create(params)` gives back a `Message`. To get a `CompletableFuture` for a particular request, insert `async()` before `messages()`:

```java
Message syncResult = client.messages().create(params);
CompletableFuture<Message> asyncResult = client.async().messages().create(params);
```

In both lines, `client` is the same `AnthropicClient` and `params` is a `MessageCreateParams`.